The Troubleshoot Claude Tag setup page is the starting point when Claude says it can't reach a service that an admin has connected, and the checks at the top of it come first. After those, the admin opens the channel's page from the **Channels** tab under **Claude's access** and confirms that the connector appears in that page's **Claude's access** table. The last step is to run the test again in a new thread.